# Worked Example: Researching a Stock's Owners with Invezgo

An investor wants to learn who owns the stock coded BBRI and uses Invezgo, the Claude connector for Indonesia Stock Exchange (IDX) data.

**The opening question.** The investor types an example prompt from Invezgo's marketplace listing: "Who are the biggest shareholders of BBRI?" The connector's shareholder composition data addresses this kind of question. It includes owners above 1% and owners above 5%, and two listed tools carry those thresholds in their names: `above-one-percent` and `above-five-percent`.

**Looking further into ownership.** Shareholder composition in Invezgo has three more parts: KSEI ownership broken down by investor type, insider transactions and shareholder relationships. The investor can ask about each in turn. The tool list also contains `insider` and `free-float`.

**Turning to the company.** Next come the fundamentals. Invezgo provides financial statements, key statistics and ratios, and company profiles. Its corporate action calendar tracks dividends, rights issues and stock splits, and it carries IDX disclosures and news as well. Listed tools include `financial`, `information`, `calendar` and `disclosure`.

**Relating it to holdings.** To finish, the investor uses another of the listing's examples, "Summarize my portfolio performance". This prompt leaves the market data and draws on the investor's own Invezgo account, which the connector is able to read.

The session moves from large holders to insiders, then to company filings and events, and ends with the investor's own positions.